**The fallback model can't use the earlier thinking anyway. Any harm in filtering out `type == "thinking"` blocks to tidy the request?**

There is harm: never strip thinking when a conversation switches Claude models. Under preserved thinking, the filtering is itself an edit to the history and can surface as a break such as `predecessor_missing`, which signals a thinking block missing from the chain.

The filter also solves nothing. As of 2026-09-03, the API dropped a block that the current model could not read instead of rejecting the request, in both the `"error"` and `"drop_block"` modes of `prefix_mismatch_behavior`. A model switch by itself never fails the prefix check, so stripping adds a failure that the switch did not have. Replay the thinking blocks as received.